Only grants carry the claim `platform`, so requiring it lets Keycloak stand in for the `typ` check it doesn't perform for a self-hosted Claude Managed Agents deployment. Proving that the requirement is active takes a temporary swap to a claim name absent from grants, for example `platform_test`. The test agent's next tool call has to produce an `answer` of `invalid_request` in its session's deployment log. The swap is made in the `jwt-claim-enforcer` executor, and it can stop any agent until it is undone.